`customID`, `custom_id`, `customId`: these three look interchangeable, yet the Claude PHP SDK treats them differently as the ID key of a request in a message batch (several Claude API requests submitted in one call). The first two work. The third is sent exactly as typed, which leaves that request without a `custom_id`.

```php
['customID'  => 'req-1', 'params' => [...]],  // works
['custom_id' => 'req-2', 'params' => [...]],  // works
['customId'  => 'req-3', 'params' => [...]],  // no custom_id on this request
```

These entries belong in the `requests:` argument of `$client->messages->batches->create()`.